**I want my Claude eval table split by customer segment, but it's grouping by difficulty. What controls that?**

The order of the `tags` list does. In the `results.jsonl` rows that `/claude-api build-eval` defines, `tags[0]` is the primary grouping key and becomes the section header in the eval table. Move the segment to the front:

```json
{"tags": ["enterprise", "hard", "german"]}
```

The remaining entries appear as chips (short labels) beside the prompt in both the eval view and the transcript view. Use them for whatever a reader needs in order to interpret a score, such as difficulty, source, user segment or language. Sidecar data like provenance IDs or raw annotator notes belongs in `meta`, which is carried along with the row but never rendered.